A channel rule in Claude Tag can set the environment that a Slack channel's sessions run on. When one does, the line under **Environment** on the channel's page names the rule. Slack Connect channels and channels with channel-only access don't use it. For any other channel, open that rule from the **Channels** tab. If the rule's page warns that the environment no longer exists or is limited to some members, choose another environment or **Inherit**.